**Skipping manual `McpClient` setup in a Spring Boot application**

A Java developer testing a Model Context Protocol (MCP) server has two routes: write the `McpClient` connection code by hand, or let Spring auto-configuration create the clients. The second route begins with a new boot starter application and one added dependency from the `org.springframework.ai` group.

```xml
<dependency>
    <groupId>org.springframework.ai</groupId>
    <artifactId>spring-ai-starter-mcp-client</artifactId>
</dependency>
```

This dependency is the Spring AI MCP Client Boot Starter, whose artifactId is `spring-ai-starter-mcp-client`.